**I've spent an hour on this. My plugin's MCP server starts in Claude Code but never in a claude.ai chat. Is that a bug?**

If it's a local MCP server, meaning one the app starts as a command, it isn't a bug. Chat ignores local servers by design. They load in Claude Code and in Cowork sessions that run on the person's computer.

Whenever a plugin component is present on one Claude surface and missing on another, check what each app loads before you debug. Skills and commands load everywhere. Agents and hooks load in Cowork and Claude Code, and chat ignores them without an error, except in the unified Claude experience that combines chat and Cowork. A remote MCP server in `.mcp.json` works in chat once the person adds or connects it under **Connectors**.